**When the same guidance keeps getting repeated**

Pasting identical instructions into conversation after conversation is a sign that a prompt is the wrong container, since a prompt works at the level of one conversation and suits a one-off task. Claude Managed Agents (beta) offers an alternative for recurring guidance that is loaded on demand. That alternative is the skill, a reusable resource based in the filesystem.